A freelance event planner uses an AI assistant the way she uses a search box: one question, one answer, and then she does the work herself. She wonders whether it is meant for anything larger than that.

Anthropic's Claude product overview page (claude.com/product/overview) addresses this under the heading "Give Claude more." Its instruction is "Hand Claude a task, not just a question." The page names three kinds of work to bring: routines, tangled ideas and big projects.

The reason it gives is time: asking Claude for more than an answer gives a person time back to make a call. For the planner, the change lies in the request. She describes a piece of work she wants done, such as pulling information together or making a first draft, and hands that whole task to Claude.